Everything worked until Ousmane added one debugging line. He runs a Ruby program that Claude for Desktop launches to answer questions about bus delays, and he inserted this to watch requests arrive:

```ruby
puts "Processing request"
```

After that, the server broke. His program is a STDIO-based Model Context Protocol (MCP) server, meaning it exchanges JSON-RPC messages with the host over standard input and output. In Ruby, `puts` and `print` write to standard output (stdout) by default, so his debug text corrupts those messages. A STDIO-based MCP server in Ruby must never use either method. He removes the line and logs to stderr instead:

```ruby
require "logger"
logger = Logger.new($stderr)
logger.info("Processing request")
```

The restriction is specific to STDIO servers; an HTTP-based MCP server can log to stdout.